**Validation of our customer-managed key came back `success`. Can I close the incident? And what would I have done on `failure`?**

Keep it open for now. On the Claude Admin API, `POST /v1/organizations/external_keys/{external_key_id}/validate` tests one workspace at most. Your key management service might still refuse the others, as can happen with an AWS key policy that lists workspaces. After `success`, check every workspace that uses the key.

A `status` of `failure` splits into two cases, based on the `error` message:

- The message says to try again: follow its instruction, then validate once more.
- The message says anything else: look up the fix in Anthropic's Troubleshoot CMEK guidance.

Validation is the step that follows either encryption key event from organization webhooks (beta).